A film subtitling pipeline builds its URLs with one function that appends `/events/stream` to any resource. Sessions work. Every attempt to follow the translator subagent fails with "not found."

The shared suffix is the bug. In Claude Managed Agents (beta), `/events/stream` exists only at the session level, and a session thread's stream has a shorter ending:

```text
GET /v1/sessions/{session_id}/events/stream
GET /v1/sessions/{session_id}/threads/{thread_id}/stream
```

No `/threads/{thread_id}/events/stream` endpoint exists, so the URL builder needs a separate case for threads. Both valid paths accept `event_deltas[]` for live text previews.

If the corrected path still returns 404, check the session and thread IDs, and confirm that the request sends the managed-agents beta header (`managed-agents-2026-04-01`). The thread endpoints are beta-gated and do not exist for a request without that header.